Pricing is the Claude Platform documentation page that gathers the complete price list for Claude (https://platform.claude.com/docs/en/about-claude/pricing). Among its contents are the batch discounts and the prompt caching rates. For Claude Opus 4.8, for example, the Batch API takes 50% off input and output, a 5-minute cache write costs $6.25 per million tokens, a 1-hour cache write $10, and a cache read $0.50. Cache read prices differ from model to model, so those Claude Opus 4.8 figures should not be carried over to another model without checking the Pricing page.